**Is the 4.6 deprecation of `budget_tokens` limited to Anthropic's own API?**

*I figured the deprecation was a Claude API thing and that running Claude Opus 4.6 on Google Cloud would avoid it.*

Changing platforms won't avoid it. Extended thinking, meaning Messages API requests with `thinking.type: "enabled"` and a `budget_tokens` value, is deprecated for Claude Opus 4.6 and Claude Sonnet 4.6 on Claude Models on Google Cloud, whether Anthropic managed or Google managed. The same deprecated status holds for those two models on Amazon Bedrock (bedrock-runtime), Claude Platform on AWS and Microsoft Foundry hosted on Anthropic.

Plan a move to adaptive thinking, the recommended alternative. Drop the budget, change the type to `"adaptive"`, and select an effort level.